Pricing a backyard fence depends on length, material and terrain, so an installer's office staff phone every web lead, collect the details and type them into an estimating system. The company's developer wants the website chat to take over that routine.

The "quote generation" task in Anthropic's car insurance chatbot example, built with Claude, gives a four-step pattern:

1. Ask appropriate questions to determine quote eligibility.
2. Adapt the questions based on the customer's responses.
3. Submit the collected information to the quote generation API.
4. Present the provided quote to the customer.

Steps three and four rely on tool use: Claude sends a request to use the quote API tool with the customer's information, receives the response, and synthesizes it into a natural reply. For the fence installer, the estimating system plays the part of the quote generation API, and each step can be prompted and evaluated.